An art teacher wants a button that captures a still picture of what she is watching in a remote lesson. Lucía, who builds the studio's Windows app, must tell her whether the capture worked or could not be made.

The Zoom Video SDK for Windows reports this through two canvas snapshot callbacks on `IZoomVideoSDKDelegate`, the interface whose methods receive SDK events. `onCanvasSnapshotTaken` is called when a canvas snapshot is taken successfully, and it passes an `IZoomVideoSDKUser*` and the boolean `isShare`. `onCanvasSnapshotIncompatible` is called when a snapshot cannot be taken due to compatibility, and it passes only the user.

```cpp
void onCanvasSnapshotTaken(IZoomVideoSDKUser* pUser, bool isShare) override {
    // Called when canvas snapshot is taken successfully
}

void onCanvasSnapshotIncompatible(IZoomVideoSDKUser* pUser) override {
    // Called when snapshot cannot be taken due to compatibility
}
```

Because success and incompatibility have separate methods, Lucía shows a confirmation from the first and an explanation from the second.